A museum archivist is scanning old postcards for an image recognition project. He has two practical questions about connecting Claude to a vision service: is there a tool for sending pictures in, and is there one for looking up background jobs?

The tool list of the Roboflow plugin for Claude has a name matching each question:

```
image_upload
async_tasks_get
```

`image_upload` is the tool named for uploading images. `async_tasks_get` is named for getting asynchronous tasks, that is, work that proceeds without the caller waiting on it. The two appear alongside the plugin's other groups: agent tools such as `agent_chat`, annotation tools such as `annotations_save`, auto-labeling tools such as `autolabel_start`, and device tools such as `devices_list`.

The Claude marketplace page shows these names without parameters or descriptions. To give his agent the tools, the archivist selects "Add to Claude" on the Roboflow listing.